**Q: I pay a few freelancers through PayPal. What does Claude actually pull from my account when it's getting my 1099 list ready?**

In year-end mode, the tax-season-organizer skill in Anthropic's Small Business plugin tells Claude to pull the "Goods & Services" payments that your business sent during the tax year. Payments you received are not part of the pull. For each recipient it captures the name or email, the total aggregated for the year, the transaction type ("Payment" or "Business Payment") and the date.

Four kinds of transaction are excluded: personal payments marked "Friends & Family", refunds, disputes, and transfers to the business's own accounts. Year-end mode is the skill's contractor-payment path, and it covers US federal tax.